**We're both a vendor and a customer. Which account gets charged in each direction?** *Our app bills clients for Claude usage, and we've also linked our org to another company's tool.*

Follow the organization that is billed. With Linked billing, a beta feature of Claude Platform OAuth, payment comes from that organization's account:

- When your app bills a client, the client's Claude organization pays.
- When the other company's app bills you, your own organization pays.

In both directions, credit bought in the Claude Console for the billed organization can pay for the requests, and an organization on invoiced billing is invoiced for them. Not all credit qualifies: some promotional credits from Anthropic can't pay for these requests.